With a filing deadline approaching, a general counsel asked whether the argument section her team had generated with Claude could go straight to the court clerk. It read well, and the citations looked complete.

The section came from the brief-section-drafter skill in Anthropic's claude-for-legal litigation-legal plugin, and the skill is explicit that it does not produce a final brief. It produces a draft. Every citation needs verification, and every argument needs a partner's review. The draft shows where checking is due through inline markers such as `[VERIFY: specific factual assertion]`, `[UNCERTAIN: specific legal proposition]` and `[CITE NEEDED: specific cite — fact/rule believed but cite not yet pinned]`. A draft with unresolved markers is not final. Her team has to run the authorities through a research platform and have a partner review the arguments first.